An engineer moves to a new employer, which has HIPAA readiness enabled with Anthropic, and brings along a favorite script that reads local session transcripts from the Compliance API to find commonly repeated coding tasks. Local sessions are those run on users' own machines. The script finds nothing older than a month.

This is expected. For an organization with HIPAA readiness enabled, the Compliance API captures only Claude Code and Cowork local sessions, and it stores their transcripts for 30 days rather than the 6-year default. The script has to work within that 30-day window.

Zero data retention (ZDR) narrows things further: when ZDR is in effect for a local session, the Compliance API does not capture it. Before debugging an empty or short result, the engineer checks which data handling arrangement applies to the organization.